It is February 2026, and a self-employed carpenter is finally looking at his 2025 numbers. He asks how his tax should be split into installments, not realizing that the last date, January 15, 2026, has already gone by.

The tax-season-organizer skill in Anthropic's small-business plugin divides the annual tax liability across the remaining quarters, but that division covers only quarters still ahead. A quarter whose due date has passed is not part of it. When no quarters are left, as in the carpenter's case, the skill tells Claude to say that the balance is due with the return and to note the filing deadline.

Any unpaid past quarter is called out by amount and date, because a late payment accrues interest and penalty from its own due date.